A PDF that Claude reaches by URL is processed the same way as a directly attached PDF document, and the Claude API returns its content as base64-encoded data. For a webpage, what the API retrieves is the full text content at that address. Both behaviors come from the web fetch tool, a server tool that the API runs during the request.